**What an MCP `events/stream` carries**

`events/stream` in the MCP Events extension (SEP-3415, Final, created 2026-10-05) is a logical stream: the sequence of messages tagged with one subscription's ID. On stdio it shares stdout with all other server messages. It carries only that subscription's `notifications/events/*` messages and is not a general server-to-client channel. Other notifications, including `notifications/tools/list_changed`, `notifications/resources/updated`, progress and logging, continue to use the mechanisms of the core protocol.